A bookkeeper's assistant agent works on a desktop with a banking app and a mail client. Its developer, Ruben, set approvals for typing only, reasoning that clicks are harmless. Then he noticed that "Pay now" is just a button.

Ruben's agent uses the beta computer toolset (`computer_toolset_20260801`) in the Anthropic Python SDK. Its `confirm` callback, asked before each call, sees the tool and its input, such as `left_click` with a coordinate. It does not see what that click does on the screen. When the desktop has applications that can send, pay or delete, a person should approve clicks too:

```py
import json
from anthropic.tools.computer import BetaComputerConfirmContext

def confirm(context: BetaComputerConfirmContext) -> bool:
    if context.member in {"screenshot", "zoom", "cursor_position"}:
        return True
    return ask_user(f"Allow {context.member}?\n{json.dumps(context.input.to_dict(), indent=2)}")
```

`ask_user` stands for Ruben's own prompt, and only `True` approves the call.